**My tool isn't in the connectors directory. Am I stuck?**

*Our team relies on a fairly niche app, and it has no listing in Anthropic's directory of connectors for Claude. Any options left?*

Possibly. When a tool lacks its own entry in the connectors directory, you may be able to add it to Claude as a custom connector. You can either find one that already exists or build one, much as you can with Skills. It isn't guaranteed for every tool.

Apply the same caution you would with Skills and install connectors only from trusted sources. Connecting Claude to an external service grants access to read, and sometimes modify, the data in it. It's also worth checking whether your app sits under a broader entry, the way Jira and Confluence both sit under Atlassian.